**A recurring job marked Paused, By Claude**

Kwame, a site reliability engineer, gets a notification that his hourly repository check is on hold. He didn't pause it, and nobody asked him.

In Claude Desktop on third-party (3P) 19.28495.1 or later, an unattended run of a recurring scheduled task (a prompt saved with a schedule) in the Code tab can pause its own task without asking, in every permission mode. The app notifies the user, and the task's page shows **Paused** with **By Claude**. A deny or ask rule for `mcp__scheduled-tasks__update_scheduled_task` still applies, so such a rule is how Kwame blocks the pause or requires a prompt for it.

The Claude tab has narrower conditions. In version 20.12914.0 or later, a run there in **Auto** on macOS and Linux can pause its own task without asking, if the safety classifier allows it.